A data engineer named Tomasz has a nightly import script that crashed. He tells Claude Code, "It throws some kind of type error near the parsing part," having boiled forty lines of terminal output down to one sentence to keep things tidy.

His summary dropped the details that matter most. When asking Claude Code to fix an error, Tomasz should paste the full stack trace verbatim, meaning the whole error output copied exactly as it appeared. The exact filename, the line number and the message text are what allow Claude to find the right location in the code quickly, and a paraphrase such as "some kind of type error" contains none of them. So he copies the complete trace from the terminal, pastes it into the prompt unedited, and asks Claude to fix the crash.